One-fortieth, one-twentieth or one-tenth of the base input price: which share applies depends on the Claude model handling the request. The smallest share, 2.5%, goes with the 5.1 and 5.2 versions of Claude Fable and Claude Mythos. The 5.5 and 5.6 versions of Claude Opus and Claude Sonnet sit at 5%. Outside those eight models, the share is 10%. These percentages price prompt caching reads, and they explain why Claude Fable 5.1, with $10 per million input tokens, charges $0.25 per million tokens read from cache.